Pacific Community Ventures (PCV) is a mission-driven community lender that backs small business owners who cannot get capital or quality mentorship from traditional banks. According to Anthropic's customer case study, PCV's team now runs qualitative research at 10x or more its old scale using Claude. One example of that broader shift is a nationwide worker voice survey that reached close to 300 workers. PCV collected it with AIKKA, its voice survey tool, which runs on Claude Opus through the API.